A partner at a small venture fund keeps the firm's deal records in one browser tab and drafts her thinking with Claude in another. Several times an hour she flips between them to look something up, and she wonders whether the two can be brought together.

If those records live in Affinity, the Affinity listing in the Claude marketplace addresses this. It is found at claude.com/marketplace/plugins/affinity, and its purpose is to bring a firm's Affinity data into Claude. The tagline on the listing reads "Search, update, and prep deals without switching tabs." The page has an "Add to Claude" link, which opens in a new tab. According to the listing, the firm's data is then available directly in the conversation.